**The tool result went through, but the next prompt did not**

Two events sent moments apart to a Claude Managed Agents (beta) session can get different outcomes once its spend is at or over the cap. A `user.tool_result` settles something already in progress, so it is recorded without triggering a new model request. A fresh prompt would begin new work, so it receives status 400, and the error text names the accepted settle events: `user.tool_confirmation`, `user.tool_result`, `user.custom_tool_result` and `user.interrupt`. The session budget blocks every work-starting event this way, `user.message` included.